At a logistics company, Hana operates a proxy that limits how much each developer can use, and the gateway for Claude Code passes each developer's email along to that proxy. She wants to know what happens when the proxy refuses someone's request with a 429 status: does the gateway simply try another route and so get around her limit?

Since Claude Code 2.1.267 it does not. That release changed the gateway's handling of `forward_user_identity` upstreams, an upstream being a destination the gateway sends requests on to. When such an upstream answers 429 for a developer whose email was forwarded, the gateway returns the 429 as-is to that developer instead of failing over to the next upstream. The reason is the one Hana cares about: the proxy's per-user limits hold. The change applies to developers whose email was forwarded.